Allowed audiences is a setting on the Google Cloud OpenID Connect (OIDC) provider used by a Claude Tag Google Cloud identity connection. Leave it at Google's default, which is the provider's own resource name; Google accepts that name with or without a leading `https:`. Claude sends the name exactly as it was entered in Claude's admin settings. If you choose to pin allowed audiences instead of keeping the default, pin the identical spelling.